An upgrade hangs at a waste-collection contractor, yet drivers' supervisors still get route answers from Claude. The engineer files a low-priority ticket for next week.

The ticket should be urgent. When a Helm rollout of a Claude Enterprise MCP tunnel doesn't finish, the old pods serve only until they restart, so a stalled rollout needs correcting immediately.

Diagnosis starts from the status of a new pod, since each status points to its own fix. `Pending` is one example: a rollout adds a pod, and the cluster must have room for it, so check for that room. Other statuses, including `CreateContainerConfigError`, `Init:0/1` and `CrashLoopBackOff`, lead to different checks. Installs done through Argo CD or `kubectl apply` follow these Helm instructions wherever the tool has none of its own.